Defaults, batch and flex APIs, and cheaper models for automations that no human controls can stand in for per-person caps on tokens or dollars, and one company tries to work this way so employees can reach any level of intelligence. The same company expects always to be on the latest frontier of models, and for that reason it does not want its people or features overfitting to how one particular model behaves. The company is Ramp, and its CTO Rahul Sengottuvelu described the approach to Boris Cherny in Anthropic's Office Hours series.